**Briefing: Does the Zoom Phone Smart Embed CRM Guide Fit Your Project?**

**What it is.** "Zoom Phone Smart Embed CRM Integration" is a use-case guide inside the Zoom plugin, a partner-built Claude plugin kept in Anthropic's knowledge-work-plugins repository on GitHub. Its subject is communication workflows for a CRM, meaning a customer relationship management system. Those workflows are assembled from Zoom Phone Smart Embed, Zoom Phone APIs that authenticate through OAuth, and ingestion of webhooks and events.

**When it applies.** The guide singles out four use cases as high-value, and a project that matches one of them is on the guide's ground.

- Staff need to start a call by clicking an entry in an account or contact table (click-to-call).
- Dispositions and notes need to be synced once a call has ended.
- Follow-up goes out by SMS, and its status has to be tracked.
- Supervisors want dashboards that update in real time, using webhook updates.

**Which skills it calls for.** Four of the plugin's skills are listed as needed for this integration:

- `phone`
- `zoom-oauth`
- `zoom-rest-api`
- `zoom-webhooks`

Only `phone` carries the label of primary skill. The guide gives this as one list for the whole integration.

**Where it leads next.** For further reading, the guide points to three files that belong to the primary skill, given as paths relative to the guide's own location: `../../phone/SKILL.md`, `../../phone/RUNBOOK.md`, and `../../phone/references/deprecations-and-migrations.md`.